A help-desk technician, Tomás, is rolling out Claude Desktop on third-party (3P) with the Claude API provider. One team has a static key and works fine. Another team has neither a key nor a script that supplies credentials, and their login page never loads.

The difference is browser sign-in. Claude Desktop on 3P contacts `platform.claude.com`, the browser sign-in page, only when no static key or credential helper is configured. The first team never needs that host, and the second team does.

Allowing `platform.claude.com` on the perimeter firewall isn't enough. **Sign in with Claude Console** also needs `hcaptcha.com`, `*.hcaptcha.com`, and `challenges.cloudflare.com`, plus `api.workos.com`, `auth.workos.com`, and `sso.claude.com` if users sign in to Claude Console with single sign-on. The in-app **Egress** list, which computes an allowlist from current settings, can leave these hosts out, so Tomás adds them by hand.